Bedtime stories come in two lengths on a children's storytelling app, and its Java code repeats the whole request setup for each. The developer would rather adjust the short version's length, yet the finished object exposes no way to change a field.

Request and response objects in the Anthropic Java SDK have no setters. A variation is made by copying: `toBuilder()` turns an existing instance back into a builder, and `build()` produces a new object from it.

```java
import com.anthropic.models.messages.MessageCreateParams;
import com.anthropic.models.messages.Model;

MessageCreateParams params = MessageCreateParams.builder()
    .maxTokens(1024L)
    .addUserMessage("Tell a story about a sleepy fox")
    .model(Model.CLAUDE_OPUS_5_6)
    .build();

MessageCreateParams modified = params.toBuilder().maxTokens(2048L).build();
```

Afterward `modified` carries 2048 while `params` still holds 1024, because changing a builder never alters an object that was already built. Most request and response classes have `toBuilder()`. Unions, such as `ContentBlockParam`, and enum-like classes, such as `Model`, do not.